Two evenings went into copying and pasting from a nutrition report into slides, and the dietetics student doing it now wonders whether to ask Claude to nudge every shade of green as well.

The recommended split in Claude.ai is to use Claude for the heavy lifting. Claude quickly outlines the important sections, which saves the time that copying and pasting would take. After that first pass, Claude remains the tool for larger structural changes, such as reordering the narrative or reorganizing a section. Colors and smaller details are for the student to tweak herself. With the Canva connector connected, Claude generates a complete deck that she can open and edit directly in Canva, where she makes those small adjustments.